Marking a value as sensitive, in a configuration for the Anthropic Terraform provider (in beta), changes what the plan displays and leaves storage as it was. The value is hidden from plan output, but Terraform still writes it to state, its plain-text record of everything you configure. Someone with access to the state can therefore read a sensitive value even though the plan concealed it.